Two threads of one Claude Managed Agents session can be stopped for different reasons: one has hit the session's spending cap, and the other needs the client to answer a tool call. The client should reply to that tool call in the usual way, because no model request results from settling it. In this situation the pending ask determines what the session reports, so its `stop_reason` is `requires_action` rather than `budget_reached`.